Patent-mode intake in the `/claim-chart` skill of Anthropic's claude-for-legal repository collects three things beyond the common questions. One is the patent number and the asserted claims, independent and dependent; unasserted claims are not charted unless the user asks. Another is the priority date, which establishes the §102 bar and the effective filing date for the AIA or pre-AIA regime. The last is existing constructions: a Markman order (the court's claim-construction ruling), stipulated constructions, or constructions proposed in briefing.